**Replaying `agent.tool_use` events to rebuild a file**

The `agent.tool_use` events in a Claude Managed Agents (beta) session log record the agent's file changes, so replaying those for one `file_path` in order yields the file's final text. A `write` sets the content outright, and each `edit` swaps one string for another once. With the Anthropic Python SDK:

```python
BETAS = ["managed-agents-2026-04-01"]
content = ""
for ev in client.beta.sessions.events.list(session.id, limit=1000, betas=BETAS):
    if ev.type != "agent.tool_use" or "brief.md" not in str(ev.input.get("file_path", "")):
        continue
    if ev.name == "write":
        content = ev.input["content"]
    elif ev.name == "edit":
        content = content.replace(ev.input["old_string"], ev.input["new_string"], 1)
```